Having finished a practice binder design run on a public protein, a graduate researcher plans to move to the lab's own target and asks whether the files should be handled differently.

The Binder Gauntlet guide, in Anthropic's anthropics/life-sciences repository, separates the two cases. On the first run, nothing is sensitive: the sample target is public and the designs are new sequences that belong to the user. On a user's own targets, the target identity, the site and the designed sequences may all be confidential to the research programme.

For that case, the guide says to keep the work volume, the image registry and the outputs where such material is allowed. It adds a reminder that the session transcript and the job logs, which record what ran, contain this material too.